**Q: I turned on citations and noticed that Claude's answer doesn't match my document word for word. Is something broken?**

Nothing is broken. With Claude API citations, a response block's `text` is Claude's own wording of the claim, and the attached `cited_text` holds the original passage from your document. This block comes from the Claude Cookbook citations notebook, which uses `claude-sonnet-5-5`:

```json
{
  "type": "text",
  "text": "Points have an expiration period of 12 months from the date they are earned.",
  "citations": [
    {
      "type": "char_location",
      "cited_text": "Points expire 12 months after they are earned. ",
      "document_title": "Loyalty Program Details"
    }
  ]
}
```

Show `text` as the answer, and show `cited_text` wherever readers need the document's actual words.